Some objects in Claude Managed Agents never cause Anthropic to POST to a registered webhook endpoint. A handler can learn by webhook that an environment was created, updated, archived or deleted, yet it hears nothing about one category inside that environment. The silent category is the environment's self-hosted work items. As with individual memories and memory versions, these items produce no webhook deliveries at all, whatever event types the endpoint subscribes to.